**Checking whether a Workspace is archived, and other basics**

Whether an Anthropic Workspace has been archived shows in a single value: `null` means that it is not archived, and an RFC 3339 datetime string gives the time of archiving. That value is `archived_at`. The creation time uses the same datetime format and appears as `created_at`, while the hex color code that stands for the Workspace in the Anthropic Console appears as `display_color`. All three belong to the Anthropic Terraform provider's `anthropic_workspace` data source.